**Isn't Anthropic's Claude Science product guide just a feature tour for bench scientists? I run IT for a research group and wasn't planning to read it.**

No, a good part of it is aimed at people in your role. The guide opens with which Claude surface to reach for when. After that it goes deep on deploying Claude Science, Anthropic's beta application for the digital steps of life science, inside a research organization. That deployment material includes customer examples, a rollout roadmap, and answers to the questions that CIOs and IT leaders ask. Anthropic lists the guide as a 38-minute read.